**Looping over `versions.list` in Python**

`client.beta.agents.versions.list` takes an agent ID and gives access to that agent's full version history in Claude Managed Agents (beta), where an agent is a versioned configuration. Each item exposes its number as `version` and a timestamp as `updated_at`:

```python
for version in client.beta.agents.versions.list(agent.id):
    print(f"Version {version.version}: {version.updated_at.isoformat()}")
```

The API paginates the results, and the SDK is able to fetch every page, so the history shows how the agent changed over time.